**Our company runs on Infor and I've just been asked to find out whether Claude can hook into it. Is there something for that, and which Infor product does it cover?**

There is an Infor plugin on the Claude marketplace, listed at claude.com/marketplace/plugins/infor. It connects Claude to Infor CloudSuites, and the listing says that it is "Starting with M3," so Infor M3 is the first product it covers. If your company uses M3, that is the system where the plugin's described functions apply, such as tracing how a purchasing or production issue affects orders and then acting on it. The marketplace page has an "Add to Claude" link.